**SSE keeps coming up in our design review for a Claude support chat service. What is it, and why would we want it?**

SSE stands for Server-Sent Events, and it allows real-time streaming of responses from the server to the client. In your design, the server is the HTTP service that wraps your Claude chatbot code, built with something like Flask or FastAPI. The client is the web interface your customers use.

You would want it for the experience it gives users: SSE provides a smooth, interactive feel when working with large language models (LLMs) such as Claude. Customers see the reply progressively and don't have to wait for the entire response.

SSE is one of several characteristics the service could have, alongside caching and context retention. To benefit from it, set up the front end to handle incoming chunks of text and display each one on arrival.